**Server side of `cma-egress` is done on our self-hosted Claude Managed Agents cluster, but the dispatcher is still scaled to zero. What's left for the sandboxes?**

List the server's two Services with `kubectl -n cma-server get svc`; a new install calls them `cma-server` and `cma-server-egress`. In `cma-values.yaml`, switch `egress.mode` to `gateway` and add a `gateway` block with those names, keeping your other `egress` values:

```yaml
egress:
  mode: gateway
  gateway:
    serviceIP: 34.118.224.53   # the address that you chose
    serverService: cma-server
    serverEgressService: cma-server-egress
    apiServerCIDRs:
      - 203.0.113.10/32        # the cluster's API endpoint
```

If the API endpoint's port isn't 443, set `egress.gateway.apiServerPort`. Where Amazon VPC CNI enforces network policy, leave it at `443` and add the `kubernetes` Service's `CLUSTER-IP` to `apiServerCIDRs` as a `/32`. This upgrade starts the dispatcher again:

```bash
helm upgrade cma kubernetes/chart --namespace cma -f cma-values.yaml --wait
```